**Can a Claude Code mod draw a frame around a piece of text? And will the frame hug the text?**

It can draw one. The `Box` element, which lays out other elements in a Claude Code mod, takes a `borderStyle`, and `'round'` gives a rounded border:

```javascript
Box({
  flexDirection: 'column',
  children: [
    Box({
      borderStyle: 'round',
      paddingX: 1,
      children: [Text({ children: ['text'] })],
    }),
  ],
})
```

The frame does not hug the text in this arrangement. Placed inside a column `Box` in a pane, the rounded border stretches to the full width of the pane, even around one short line. A pane is a sidebar beside the transcript in a wide fullscreen terminal, or a framed region above the prompt otherwise.